**My eval's results summary shows a huge jump for the new Claude prompt. Safe to report the aggregate as is?**

Recompute it first. Take the raw per-case `grade` values and calculate the headline number yourself, without trusting the aggregate field.

Two kinds of mixup produce phantom breakthroughs. One is mean versus sum, where a total gets read as an average or the reverse. The other is per-rep versus per-case, where a figure calculated over individual repeated runs is confused with one calculated over cases. Either can make a number leap with no real change in quality. If your own calculation from the raw rows disagrees with the summary, find the cause of the mismatch before you report any result.